Kofi is writing startup logic for a command-line tool that spawns Model Context Protocol (MCP) servers over STDIO. Some of those servers expect the old opening handshake and some do not. His tool supports both styles and must choose correctly each time.

MCP proposal SEP-2575, "Make MCP Stateless" (created 2025-06-18, status Final), gives such a client a probe that it SHOULD perform first:

1. Send `server/discover`, the discovery RPC, with the MCP Protocol Version `_meta` field set to the client's preferred new version.
2. If the server supports that version, or any new-style version that the client also supports, use the discovered version for subsequent requests.
3. If the server returns `Unsupported protocol version` or `Method not found`, fall back to the client's legacy version and perform the `initialize` handshake.

Kofi handles both error messages in the fallback branch. Authoritative requirements live in the current MCP specification, as the SEP is historical.